**Timeline: one token's hour on a Zoom WebSocket**

This timeline applies the patterns in the WebSocket connection guide of the Zoom plugin, from Anthropic's knowledge-work-plugins repository. The guide's lifecycle has five steps: generate a Server-to-Server OAuth token, open the connection with it, receive events in real time, handle disconnects and reconnect, and close when done.

**Minute 0.** The client requests a token. The response carries `access_token` and `expires_in`, usually 3600 seconds; the guide says tokens expire after 1 hour and should be refreshed before then.

**On `open`.** The heartbeat starts. It calls `ws.ping()` every 30 seconds, but only while `readyState === WebSocket.OPEN`. A `pong` event confirms that the connection is alive. Events arrive in real time throughout.

**From minute 55.** With a 3600-second token, the 5-minute buffer in the `ZoomWebSocketClient` class begins. If `refreshTokenIfNeeded()` runs now, it gets a new token from the guide's `getAccessToken` helper (it does the same when no token exists yet), records the new expiry, and closes and reconnects any existing socket:

```javascript
const now = Date.now();
const bufferTime = 5 * 60 * 1000; // 5 minutes before expiry

if (!this.tokenExpiry || now >= this.tokenExpiry - bufferTime) {
  const { accessToken, expiresIn } = await getAccessToken(
    this.accountId, this.clientId, this.clientSecret
  );
  this.accessToken = accessToken;
  this.tokenExpiry = now + (expiresIn * 1000);
  
  // Reconnect with new token
  if (this.ws) {
    this.ws.close();
    await this.connect();
  }
}
```

The old and new sockets cannot run side by side. The guide lists a limit of 1 connection per subscription, and opening a new connection closes the existing one.

**On `close`.** The heartbeat interval is cleared.